A platform engineer at a video streaming company halts a captioning agent for two minutes, starts it again, and assumes that the countdown on its stored files began anew. Her self-hosted Claude Managed Agents server runs on Kubernetes.

The restart of that countdown is conditional. The days of `dispatcher.retentionDays` start again from zero only if the dispatcher recorded the agent's pause. Two details decide whether it did. The dispatcher checks every 5 minutes, so a two-minute pause may fall between checks. It also records a pause only while `dispatcher.retentionDays` is above `0`.

If she can't be sure that the pause was recorded, the idle time of the sessions may have kept counting, and a session past its limit can lose `/workspace` soon after an unpause. An administrator can reset the idle time directly by sending an update session request with no changes to each idle or `paused` session.